**Q: How does report-builder remember my report for next time, and what if the plugin folder is locked?**

The report-builder skill in Anthropic's Small Business plugin appends the report's spec (its metrics, grouping, comparison, period and cadence) to `reference/saved_reports.md`, along with the date it was created. Saving the definition is what makes a report recurring instead of one-off.

A locked folder is the expected case, since the skill folder is read-only in most installed runtimes. When `reference/saved_reports.md` can't be written, the skill tells Claude to write the definition to `report-definitions.md` in the owner's working directory and to say where it went. The skill treats a definition that silently failed to save as the same bug as never saving it.